# Worked example: a quiz question in a Message Batch request

The goal is to have Claude answer a multiple-choice question inside a batch sent to `POST /v1/messages/batches`. The work happens in the `messages` parameter of the request's `params`, which uses the Messages API format.

**Step 1: state the question.** The `messages` array lists prior conversational turns, each an object with `role` and `content`, and the model generates the next message. A single request can hold up to 100,000 messages, but one `user` message is enough here.

```json
[{"role": "user", "content": "What's the Greek name for Sun? (A) Sol (B) Helios (C) Sun"}]
```

**Step 2: pick a content form.** The string above is shorthand for an array with one content block of type `"text"`. These two messages are therefore equivalent:

```json
{"role": "user", "content": "Hello, Claude"}
```

```json
{"role": "user", "content": [{"type": "text", "text": "Hello, Claude"}]}
```

**Step 3: mind the turn order.** Claude models are trained on alternating `user` and `assistant` turns. Splitting the question and the answer choices into two consecutive `user` messages would lead to them being combined into a single turn.

**Step 4: constrain the answer, if the model allows it.** When the final message has the `assistant` role, the response continues immediately from its content. This technique is called prefill.

```json
[
  {"role": "user", "content": "What's the Greek name for Sun? (A) Sol (B) Helios (C) Sun"},
  {"role": "assistant", "content": "The best answer is ("}
]
```

Prefill works only on models that support it. On the others, ending with a partial `assistant` response returns a 400 error, so use the version from step 1.